**Is Claude Opus 4.6 too old for automatic context summarization on Google-managed Google Cloud? What's the full list there?**

Claude Opus 4.6 is covered. The feature is threshold compaction: you set a token threshold, and the API summarizes older context partway through a request once input reaches it. On Claude Models on Google Cloud (Google managed), it is in beta through the Messages API for 17 models:

- Claude Fable 5.2, Claude Fable 5.1, Claude Fable 5
- Claude Mythos 5.2, Claude Mythos 5.1, Claude Mythos 5
- Claude Opus 5.6, Claude Opus 5.5, Claude Opus 5, Claude Opus 4.8, Claude Opus 4.7, Claude Opus 4.6
- Claude Sonnet 5.6, Claude Sonnet 5.5, Claude Sonnet 5, Claude Sonnet 4.6
- Claude Haiku 5.5